The only lawyer at a logistics startup keeps rewriting the same kind of reply and has no saved wording for it. She would like something reusable for next time. When the `/legal-response` skill in Anthropic's Legal Productivity Plugin finds no configured template, it has Claude say so, offer to help create one, and provide a reasonable default response structure.

Step 6, Template Creation, applies if no template exists and the user wants a new one. Claude is told to walk through the skill's Template Creation Guide and present the finished template for review. It then suggests that the user save the approved template to their local settings for future use. Saving it there matters because Step 2 looks for templates in local settings, for example `legal.local.md` or a templates directory. The skill supports legal workflows and does not provide legal advice.